**Recovering from an unsuccessful compaction in a Go tool run**

An error from a compaction request in the Anthropic Go SDK's tool runner is handed back to the caller, and no second attempt follows automatically. A response that merely lacks a summary is treated differently: the message history stays unchanged and a warning goes to stderr. To try again after a failed request, schedule a new compaction yourself before continuing the conversation. Under the `compact-2026-09-04` beta, the method for that is `CompactBeforeNextTurn()`.

```go
// after the compaction request returned an error, if you carry on:
runner.CompactBeforeNextTurn(anthropic.BetaCompactionConfigUnionParam{})
```